After a deploy killed a worker mid-task, a customer of an online bookshop received the same store credit twice. The shop's support agent runs on Claude Managed Agents, and `issue_credit` is a custom tool: the application executes it, here through the SDK's session tool runner, which exists for Python, TypeScript and Go.

The duplicate follows from how the runner recovers. A custom tool that was running when the process died runs again. The first attempt had already granted the credit, and the second granted it once more. Custom tools served by the runner should therefore be safe to repeat. In the bookshop's own code, that could mean checking whether a credit for the order already exists before creating one, so that a second run changes nothing and returns the same outcome.